Marta runs the back end of a furniture shop, where an agent built on Claude Managed Agents handles order inquiries. Each inquiry gets its own session, and she has been marking finished ones in a spreadsheet because she assumed the API had no call for setting a session aside.

The Claude API has one in its Managed Agents beta: the Archive Session endpoint. It archives a single session and is called with the POST method on this path:

```
POST /v1/sessions/{session_id}/archive
```

The only path parameter is `session_id`, a string that identifies the session. For a session whose ID is `sesn_011CZkZAtmR3yMPDzynEDxu7`, Marta's job posts to `/v1/sessions/sesn_011CZkZAtmR3yMPDzynEDxu7/archive`. The feature is in beta, and the example requests carry the header `anthropic-beta: managed-agents-2026-04-01`.